**Q: Designing a fresh Python client for Claude Managed Agents with async tools. Which signal should trigger my tool handling: the status change or something else?**

Use the tool call's own event. Async tools, which a session has only if it was created with them, let the agent keep working while its calls run:

```python
session = client.beta.sessions.create(
    agent=AGENT_ID,
    environment_id=ENVIRONMENT_ID,
    async_tools={"type": "enabled"},
)
```

Such a session stays `running` for as long as any other work can continue. A call that is waiting on your client might therefore never produce a `session.status_idle` event, and a handler keyed to that status can leave the call unanswered. React to each tool-use event, such as `agent.custom_tool_use`, when it arrives on the stream, and let its `evaluated_permission` value decide what you do.